Priya administers laptops for a logistics firm whose engineers work inside Linux distributions on Windows. Her organization sets a policy in Claude Desktop, and she has been asking engineers by email whether their Linux-side sessions seem to respect it.

Claude Desktop can answer that question itself. For a Code session in WSL (Windows Subsystem for Linux), Claude Desktop asks Claude Code whether it applies the policy values that Claude Desktop sent. The question matters because Claude Code's own managed settings can replace the Claude Desktop policy. WSL sessions have their own check, separate from the one for sessions that run directly on the device, and it requires Claude Desktop 18.19841.0 or later. Priya's first step is to move the engineers to that version or a newer one. If Claude Code then answers no and a policy limit is missing, the session shows a message and her collector receives an event.